**Does the call that creates a Claude batch return the model's answers in its response? I'm planning my control flow.**

No. A request to the Message Batches API creates a Message Batch, which is the group of Messages API requests you supplied, and the work happens afterward. Plan for three stages. First, the system creates the batch from your requests. Second, it processes the batch asynchronously and handles each request independently of the others. Third, your code polls, meaning it checks the batch's status repeatedly, and retrieves the results once processing has ended for all requests. So separate submission from collection in your design: one step sends the batch, and a later step checks status and fetches the output.